The `condition` field of a Workload Identity Federation rule checks the part of a SPIFFE ID that `subject_prefix` leaves open. It comes into play for Claude API access when an Idira Secure Workload Access ID has a pod or container name in the middle instead of at the end. Place the `*` in `subject_prefix` where that name occurs, then add the `condition` for the remainder of the ID. A prefix ending in `*` otherwise lets in every workload whose ID starts with it.